*What kind of company is Section, and what does it have to do with Claude?*

Section is an AI workforce transformation company, meaning it helps organizations and the people in them adapt to working with AI. Anthropic's customer case study lists it as a small company in professional services, based in North America, and names the Claude Platform as the product it uses. The stated purpose of Section's work with Claude is to help both companies and individuals become proficient, confident and effective with AI. That goal covers two audiences: businesses that want a plan for adopting AI, and the individual workers who need the skills to use it.